How does a team read an API request or response that a workspace has kept? Either Anthropic flags the copy for the team's review, or the team connects **Safety Case and Transcript storage**; there is no other route. Such copies may be kept in any workspace set to retain data, whether in your own bucket or in Anthropic-managed storage, once the organization has access to Enterprise Frontier Safeguards (beta) on Claude Models on Google Cloud (Anthropic managed). They survive later changes to workspace or organization settings.